Before hunting for problems in a spreadsheet, Claude needs to know which cells to cover and what each column mostly contains. The cells are either those the user names (`A1:F200`, for example) or, failing that, the active sheet's whole used range. Every column is then profiled for its dominant type, meaning text, number or date, and for outliers. This is Step 1, Scope, of clean-data-xls, a skill in the financial-analysis plugin of anthropics/financial-services.